**Hardening settings in the MCP tunnel compose file**

The reference `docker-compose.yaml` for MCP tunnels on Claude Platform (research preview) hardens each tunnel stack container. Images are pinned by SHA-256 digest. `user` makes the container non-root, `read_only` makes its filesystem read-only, `cap_drop` removes all Linux capabilities, and `no-new-privileges` disables privilege escalation. The `cloudflared` service shows the pattern:

```yaml
    image: cloudflare/cloudflared@sha256:0e56c13c7058fcef9c4f0e7d83372f82330548dbf8f8b366f3d8b506526d93b2
    user: "65532:65532"
    read_only: true
    security_opt:
      - no-new-privileges:true
    cap_drop:
      - ALL
```